**Q: Zoom Phone `GET /phone/call_logs`: what replaces it? And the single-record version?**

Both move to call history endpoints. The API migration map in the phone skill of the Zoom plugin, a partner-built Claude plugin in the anthropics/knowledge-work-plugins repository, gives these pairs:

```
GET /phone/call_logs             -> GET /phone/call_history
GET /phone/call_logs/{callLogId} -> GET /phone/call_history/{call_history_uuid}
```

The first change swaps `call_logs` for `call_history` in the path. The second also changes the path parameter: the legacy endpoint takes `callLogId`, while its replacement takes `call_history_uuid`. The same migration notes list April 2026 as the full deprecation date for the legacy Call Logs API (v1), a date they extract from the docs.